Looking for Claude's text in the value returned at batch submission finds nothing, since the work runs asynchronously. What comes back in the Anthropic Go SDK is a batch object: an identifier for follow-up calls plus a status. A program keeps `batch.ID`, passes it to `Get` to refresh `batch.ProcessingStatus`, and passes it to `ResultsStreaming` for the answers. The Message Batches API method that returns this object is `client.Messages.Batches.New`.

```go
batch, err := client.Messages.Batches.New(ctx, params) // params is an anthropic.MessageBatchNewParams
if err != nil {
    log.Fatal(err)
}
batch, err = client.Messages.Batches.Get(ctx, batch.ID, anthropic.MessageBatchGetParams{})
```